**Worked example: a private Keycloak behind an MCP tunnel in Claude Enterprise**

A platform team runs an MCP server for internal documentation, reached through an MCP tunnel. Its OAuth authorization server is a Keycloak instance that only the corporate network can reach, so the team has to set up sign-in through the tunnel.

**Gathering prerequisites.** The tunnel is already running, set up with Helm (Docker Compose would serve as well), and the team can edit its configuration, which includes a route to the MCP server. They fetch the authorization server's metadata, checking the usual locations, `/.well-known/oauth-authorization-server` and `/.well-known/openid-configuration`. They also line up an Owner, because adding the MCP server's connector takes an Owner or Primary Owner.

**Choosing the method.** Claude can get working endpoint URLs from Tunnel OAuth configuration, a connector setting, or from split metadata, which edits the metadata documents. Keycloak settles the question: it adds its own issuer to the redirect after sign-in, and that behavior calls for Tunnel OAuth configuration. The same choice would follow if clients on the company network read either metadata document to sign in, if the team couldn't edit both, or if it preferred no tunnel hostnames in them.

**Accepting the cost.** The metadata documents remain as they are, but the setting requires a new connector. The team tells connected members that they have to connect again.

**Preparing a client.** Tunnel OAuth configuration works with dynamic client registration or with your own OAuth client, and the team opts for its own. An own client is also required whenever an authorization server supports neither dynamic client registration nor Claude's OAuth client, which uses a Client ID Metadata Document. They register the client in Keycloak, record the client ID, and set this callback URL:

```
https://claude.ai/api/mcp/auth_callback
```

When the Owner turns the setting on, the form selects **Your own OAuth client**, matching their plan.